**We're evaluating Claude Tag for Slack and want to script its setup. Is that API generally available yet?**

No, the Claude Tag API is in beta, and only Claude Enterprise organizations can use it. If your organization is not on Claude Enterprise, the API is not available to you. The value of its beta header is `experimental-claude-tag-2026-10-21`.

Changes that your script makes are reported as events in the Activity Feed, provided the Compliance API is on for your organization when they happen. They are the same events that a change in claude.ai records, apart from a few exceptions such as replacing a secret.